**Glossary: the vocabulary of dreaming in Claude Managed Agents**

**Memory store.** The place an agent writes to as it works. Each write is local and incremental, so after many sessions the store tends to hold duplicates, entries that contradict each other and entries that have gone stale.

**Dream.** A job in which Claude cleans up such a store. It produces a new store in which duplicates are merged, stale or contradicted entries give way to the latest value, and new insights are surfaced.

**`memory_store` input.** The store that Claude verifies, deduplicates and reorganizes. It has to exist before the dream is created. With nothing but transcripts in hand, create an empty memory store and supply that one.

**`sessions` input.** The past transcripts, listed in a `session_ids` array. One dream takes at least 1 session and at most 100. Claude mines them for patterns and insights, which it folds into the output store.

**Research preview.** The release status of dreams on the Claude API. Access is requested at https://claude.com/form/claude-managed-agents, and the feature uses two beta headers: `managed-agents-2026-04-01` and `dreaming-2026-04-21`.

**Zero data retention (ZDR).** Dreams are not eligible, with one exception: self-hosted Managed Agents under Legacy ZDR. Sessions are stateful resources, so a transcript persists until you delete it.

**"Dreaming with a dynamic workflow."** A Claude Cookbook recipe for developers who want more control than the built-in feature gives. It shows how to build your own dream with prompts and models of your choosing, where you set when it runs, which transcripts it reads and what it does with them.